**`common-issues.md` on pagination for large Zoom accounts**

`common-issues.md`, the REST API troubleshooting guide in the Zoom plugin of Anthropic's knowledge-work-plugins repository, closes its pagination advice with a rule about account size. It reads: "For large accounts, always code defensively for partial results." Pagination here means retrieving a long list from the Zoom REST API one page at a time. The rule follows the guide's note that endpoints page either with `next_page_token` or with `page_number` and `page_size`.